**Token scope under workload authorization grants: agent plus credential**

Workload authorization grants, in beta for Claude Managed Agents, tie each access token to a pairing of one agent and one `wag` credential. Two agents using the same credential hold separate tokens, and an agent using two credentials holds one for each. Every session of a given agent that uses a given credential shares that token. Inline agents and outcome evaluations get no token of their own; they use the token belonging to the session's agent.